`cmek_preserve` events share the Compliance API Activity Feed with `anthropic_access` events, the Access Transparency records of human views. For an organization using customer-managed encryption keys (CMEK), one is emitted when Anthropic preserves content for safety reasons outside the customer's key. The preserved content is re-encrypted outside that key, and all other retained content remains under it. Both event types carry the same fields and differ only in type, so a single parser handles the two.